Research and information work with AI assistance is built into the CAIS platform, a platform on which alternative investment products are available. The tool that does this work is embedded directly into the platform, according to its entry in the Claude marketplace, and it goes by the name CAISey.